`max_uses` on Claude's web search tool normally limits searches across a whole turn, but it behaves differently with Resumable Messages, a beta feature of the Claude API. When a turn is resumed with a resumption token, the limit applies to each request separately. As a result, the turn's total number of web search calls can end up higher than the `max_uses` value.